# Worked example: enabling the Compliance API under three organization structures

A company uses Claude Enterprise and wants the Compliance API, which pulls activity feed events, chat data, and file content programmatically. Who enables it, and where, depends on how the company's organizations are arranged. This example follows the same request through three arrangements.

**Case 1: a single organization with no parent.** Dana is the Primary Owner. She opens Organization settings > API and enables the Compliance API. No other role in her organization could have done this.

**Case 2: two organizations linked to a parent.** Dana is now Primary Owner of one linked organization, and Ravi is Primary Owner of the parent. The task goes to Ravi. When he enables the Compliance API, the setting takes effect for every linked organization, so both are covered by his one action.

**Case 3: the parent is enrolled in Centralized Management.** Mei is an Owner of the parent organization. Under Centralized Management a parent Owner turns the API on, and she does so at admin.claude.com > API keys. She also creates a key there. Keys that a parent Owner creates at admin.claude.com > API keys cover every linked organization, so one key reaches both.

| Structure | Who enables the API | Where the setting applies or lives |
|---|---|---|
| No parent | Primary Owner | Organization settings > API |
| Linked to a parent | Parent's Primary Owner | Applies to every linked organization |
| Parent in Centralized Management | A parent Owner | admin.claude.com > API keys |